Two requests versus one is the comparison that decides between Claude's fallback options. When the SDK retries a refusal through its beta middleware, known as client-side fallback, the original request and the retry travel separately. When the Claude API handles the retry, a single request is enough. For that reason a developer should choose the API-handled option, server-side fallback, whenever it is available, and keep the SDK middleware for cases such as a model or platform where the API can't retry.